**When an authorization server rejects `offline_access` from Claude Desktop on 3P**

In access-token mode, Claude Desktop on third-party (3P) requests `offline_access` automatically during gateway sign-in, which gets a refresh token for silent refresh. An authorization server may refuse it as an unknown scope, and that is the only reason to disable the behavior. Put the server's own refresh-token scope in `scopes`, and change `appendOfflineAccess` from its default of `true` to `false` in `inferenceGatewayOidc`, a deprecated object that still functions.